**The `--aws-sigv4` option for List Workspace Rate Limits**

`--aws-sigv4` is the curl option that signs a request with AWS SigV4, the AWS request-signing scheme. On Claude Platform on AWS, a call to the Claude API's beta List Workspace Rate Limits endpoint uses it together with `--user`:

```bash
--aws-sigv4 "aws:amz:$AWS_REGION:aws-external-anthropic" \
--user "$AWS_ACCESS_KEY_ID:$AWS_SECRET_ACCESS_KEY"
```

The last part of the signing string, `aws-external-anthropic`, is the signing service name. These two options take the place of the `Authorization: Bearer $ANTHROPIC_API_KEY` header that authenticates the same call at `api.anthropic.com`.